Nadia wrote a nightly job that syncs Claude's GitHub access for every team in her company. The same well-formed request succeeds for most teams but returns HTTP 400 for one of them every night.

One possible cause is where that team's Bundle is managed. A Claude Tag Bundle grants Claude write access or read-only access to GitHub repositories, and the job changes it through Update Bundle Repositories in the beta Claude Tag API, `POST /v1/organizations/claude_tag/bundles/{bundle_id}/repositories`. Some Bundles are managed in claude.ai, and calling this endpoint on one of them returns 400.

Status 400 has other causes on this endpoint too, such as `repository_not_available` for an added entry that names nothing available to the organization, so Nadia logs `error.details.error_code` from the response body. If the Bundle turns out to be managed in claude.ai, she removes it from the job.